Would removing a request header make the errors stop? The developer of a crossword-construction helper on Claude Fable 5.2 hopes so. The app revises earlier clue lists in place, and those requests fail with a 400.

The errors come from the preserved-thinking prefix check, which compares the conversation before each replayed `thinking` block with what the block's signature recorded. Tests on the Claude API on 2026-11-25 sent an edited history to Claude Fable 5.2 under each value of `prefix_mismatch_behavior`:

- `"drop_block"` gave a `prefix_binding_mismatch` drop.
- `"error"` gave a 400.
- The field left unset gave a 400, both with and without the feature's beta header.

Omitting the beta header changed nothing in those tests. The developer can set `"drop_block"` and accept losing the affected reasoning, or append revised clue lists as new messages so that the check passes.